An inventory manager's sessions with the back-office assistant pile up many large lookup results. The developer supporting him wants lighter requests on `claude-opus-5-5` but worries about damaging the saved history.

The anthropics/commerce-agents repository has a config field for this on the Claude 5.5 models: `clear_tool_results_above_tokens`. It turns on the API's server-side context editing. Once a request passes that many input tokens, the server clears the oldest tool results from its own copy of the conversation before the model reads it. It keeps the most recent three, which is the API's default.

Because only the server's copy changes, the stored history, its signed thinking blocks and the gates' session state are untouched. The developer can see when clearing happened, too: a call on which the server cleared something logs one more line with the counts.